A water utility's release notes are about to say that its internal Claude maintenance-log summarizer is "now safeguarded". The developer's evidence is a message saying the organization has been granted access.

That claim is premature. With Enterprise Frontier Safeguards (EFS), in beta on Claude Platform, getting access for an organization doesn't turn EFS on for any workspace. The summarizer's requests are covered only after an Organization Admin turns on EFS for its workspace in the Claude Console, and each further workspace that should use EFS needs the same action. The Default Workspace can't use EFS.

Access did change one thing already: it turned on the Compliance API for the organization. The developer holds the announcement, tells the admin which workspace the summarizer uses, and notes the Compliance API change for the platform team.